# How to grant Anthropic access to a CMEK key with the Azure CLI

A customer-managed encryption key (CMEK) for Claude Platform or Claude Enterprise can live in Azure Key Vault. Anthropic reaches it through a service principal in your Entra tenant, created from Anthropic's multitenant application `anthropic-cmek-client-us`. These Azure CLI steps assume that the key already exists in the vault.

**1. Get the service principal's object ID.** Create the principal and copy the `id` field from the output:

```bash
az ad sp create --id 8635ae1a-3e5d-44e8-a4ed-e0f614466f87
```

An "already exists" error means that the principal was created earlier. Look up its `id` instead:

```bash
az ad sp show --id 8635ae1a-3e5d-44e8-a4ed-e0f614466f87 --query id -o tsv
```

**2. Assign the role on the key.** Put the `id` from step 1 in place of `<sp-object-id>`:

```bash
VAULT_ID=$(az keyvault show --name <your-vault-name> --query id -o tsv)

az role assignment create \
  --role "Key Vault Crypto Service Encryption User" \
  --assignee-object-id <sp-object-id> \
  --assignee-principal-type ServicePrincipal \
  --scope "${VAULT_ID}/keys/<your-key-name>"
```

The scope ends in `/keys/<your-key-name>`, so the assignment targets that one key rather than the vault. The role lets Anthropic's application read the key's metadata and use the key to wrap and unwrap other keys.

**3. Hand over three values.** The person who adds the key in Claude needs the vault URI, the key name, and the tenant ID. The vault URI and tenant ID come from `az keyvault show`, as `properties.vaultUri` and `properties.tenantId`.